A dashboard tells the maker of a chess-commentary tool on the Claude API that his latest prompt scored far above every earlier one, right after he raised the number of runs per case. He is about to post the figure to his team.

He should first recompute it from the raw rows. An eval's headline number should be rebuilt from the per-case `grade` values rather than trusted from an aggregate field, because mean-vs-sum and per-rep-vs-per-case mixups produce phantom breakthroughs. A total summed over more reps, for instance, looks like a better score.

With one numeric `grade` per case, the Python check is short:

```python
grades = [row["grade"] for row in rows]
headline = sum(grades) / len(grades)
```

He should also confirm whether each row stands for a case or a single rep, then report the number he computed himself.